If you decide to abandon a new self-supplied certificate authority (CA) on a Claude Enterprise MCP tunnel, two conditions apply to the previous CA: it's still active, and over 90 days of validity remain. Leave it unrevoked throughout, and keep the new CA unrevoked until setup, the certificate check and the proxy restart or reload have been redone with the old one. Afterward, revoke the unused certificate, and on Helm delete the new Secret. Docker Compose installs redo those steps with the old CA's files, including the copy to every added host. Helm installs begin by restoring the old Secret name in `certificates.caSecret`.